**I already have a Python wrapper around `xdotool`. What's the skeleton for plugging it into Claude's computer toolset?**

Subclass the beta class, forward the options, and keep your wrapper as an attribute:

```python
from anthropic.tools.computer import BetaAbstractComputerToolset20260801


class MyDesktop(BetaAbstractComputerToolset20260801):
    def __init__(self, display, **options):
        super().__init__(**options)
        self.display = display

    def close(self) -> None:
        super().close()
        self.display.close()
```

Here `display` is your `xdotool` wrapper, and a VNC client would fit the same slot. In `close()`, `super().close()` comes first so that no call is still using the desktop when it shuts. Add one method per tool from there. In the Claude Python SDK, `BetaToolsetCallContext` and the result types share `anthropic.tools.computer` with the base class, while input types such as `BetaComputerKeyInput` come from `anthropic.types.beta`.